**Q: In the Claude Academy Vertex AI course I see both "format" and `format_document` in the server code. Which is the prompt, and what does it do?**

They are two parts of the same prompt. In the example Model Context Protocol (MCP) server from the course on Claude with Google Cloud's Vertex AI, `@mcp.prompt` gives the prompt the name "format", and `format_document` is the Python function that implements it. The prompt's job is to rewrite a document in Markdown. It expects a `doc_id` argument that says which document to rewrite. "format" is the name that a client uses to request the prompt, and it is also what you select in the course's CLI after typing a forward slash.